Dmitri has already coded a dashboard that reads replies from a server nobody has written yet. If the server names its fields differently from what his page expects, he will have to rework the page.

One fix is to paste the wanted JSON into the request. The sample REST API prompt in Anthropic's guide "Scaling agentic coding across your organization" shows Claude Code both shapes exactly:

```
// Success response format:
{
  "success": true,
  "data": {...},
  "message": "Operation completed successfully"
}

// Error response format:
{
  "success": false,
  "error": {
    "code": "VALIDATION_ERROR",
    "message": "Invalid input provided",
    "details": [
      {
        "field": "email",
        "message": "Email format is invalid"
      }
    ]
  }
}
```

A success carries `success: true`, `data` and `message`. A failure carries `success: false` and an `error` object holding a `code`, a `message` and a `details` array of `field`/`message` pairs. With literal examples, key names and nesting are stated rather than described, and Dmitri can do the same with his own shapes.